The ap-processor skill, which handles vendor bills in Anthropic's Small Business plugin, sets different expectations for PDFs and photos. It notes that an uploaded PDF gives clean text extraction, with one exception: a scanned PDF is an image and should be treated as a photo. Phone photos of paper bills are affected by glare, cropping and skew. For those photos, the skill says low-confidence fields, meaning extracted values given its lowest confidence tag, are "the norm here, not the exception."